A used-car search agent keeps several dealer listings open at once. Its developer reports the open pages back to `claude-sonnet-5-6` but forgets to mark which one is in front, and the next request bounces.

In the Claude API's browser use tool (`browser_toolset_20260801`), that report is the `browser_state` block inside a `tool_result`. A non-empty `tabs` list needs exactly one `active: true` entry:

```json
{
  "type": "browser_state",
  "tabs": [
    { "tab_id": "tab-1", "title": "Documentation", "url": "https://example.com/docs", "active": true },
    { "tab_id": "tab-2", "title": "Pricing", "url": "https://example.com/pricing" }
  ]
}
```

The API also answers with `invalid_request_error` when the block sits on an `is_error: true` result, sits on a result that doesn't answer a browser member call, appears more than once in one result, repeats a `tab_id`, or has a field over its limits. A download `url`, for instance, is capped at 4,096 characters.